An IT auditor reviewing a law department's automation wants to know what the component that works out due dates can see and reach. In the `docket-watcher` managed-agent template in Anthropic's anthropics/claude-for-legal repository, that work sits in the middle of three isolation tiers, the `deadline-mapper` / Orchestrator tier. It does not touch court filings and sees structured JSON only, because filings are treated as untrusted input that may carry instructions aimed at the agent. The tier is listed with the `Read`, `Grep`, `Glob` and `Agent` tools and with a read-only gdrive connector for jurisdiction config. The README adds that `deadline-mapper` itself has no MCP and no web access. It applies rules that the deploying team has configured, so the auditor should look at the team's own rule tables to learn where a computed deadline came from.